A developer who sends Claude Haiku 5.5 a request with no thinking configuration may still see the model think before it answers. The choice of whether to think, and at what length, is made by the model. This behavior is called adaptive thinking, and Claude Haiku 5.5 has it enabled by default. It is one of the capabilities that Claude Haiku 5.5 adds over Claude Haiku 4.5.